A manufacturer has a C# maintenance dashboard and a Go sensor-alert service, and both teams want Claude through the company's AWS account.

Each SDK has a client for Claude in Amazon Bedrock, the Messages API on the `bedrock-mantle` endpoint. C# constructs `AnthropicBedrockMantleClient` from `Anthropic.Bedrock` and calls `client.Messages.Create`:

```csharp
using Anthropic.Bedrock;
using Anthropic.Models.Messages;

var client = new AnthropicBedrockMantleClient(new() { AwsRegion = "us-east-1" });

var message = await client.Messages.Create(new()
{
    Model = "anthropic.claude-opus-5-5",
    MaxTokens = 1024,
    Messages = [new UserMessageParam { Content = "Hello, Claude" }],
});
```

Go's `bedrock.NewMantleClient` returns both a client and an error, which the service checks before calling `client.Messages.New`:

```go
client, err := bedrock.NewMantleClient(
	context.Background(),
	bedrock.MantleClientConfig{AWSRegion: "us-east-1"},
)
if err != nil {
	panic(err)
}

message, err := client.Messages.New(context.Background(), anthropic.MessageNewParams{
	Model:     "anthropic.claude-opus-5-5",
	MaxTokens: 1024,
	Messages: []anthropic.MessageParam{
		anthropic.NewUserMessage(anthropic.NewTextBlock("Hello, Claude")),
	},
})
```

The region field is spelled `AwsRegion` in C# and `AWSRegion` in Go.